**From the Plugins API to a Claude Tag Bundle field**

Putting a plugin on a Claude Tag Bundle starts with knowing its ID. The Plugins API lists your organization's plugin IDs page by page, although it isn't available if your organization has HIPAA readiness enabled. The IDs then go into a Bundle field whose casing depends on the language: Go uses `PluginIDs`, PHP `pluginIDs`, C# `PluginIds` and Java `pluginIds`. In the JSON body of the Claude Tag API, a beta open only to Claude Enterprise organizations, that field is named `plugin_ids`.